**How do I stop Claude from using one desktop action, like zoom, without deleting my driver code? I'm on the TypeScript SDK.**

Use the `configs` option. In the Anthropic TypeScript SDK, the beta computer toolset (`computer_toolset_20260801`) is a single `tools[]` entry holding a family of desktop tools such as `screenshot`, `left_click` and `zoom`. You use it by subclassing `BetaAbstractComputerToolset20260801`. The options passed to that constructor can switch an individual tool off by name:

```ts
const desktop = new MyDesktop(backend, {
  confirm,
  configs: { zoom: { enabled: false } },
});
```

Here `MyDesktop` is your subclass, `backend` is whatever reaches your desktop, and `confirm` is your approval callback. The entry under `configs` is keyed by the tool's name, and `enabled: false` turns that one tool off.